Checking which Microsoft Graph permissions Claude's Microsoft 365 connector holds for the signed-in work or school user takes no permission at all; the tool is `get_granted_scopes`. Opening a specific item by URI, whether a file, SharePoint page, email, calendar event, Teams message or meeting transcript, needs a permission that matches the item (for example `Files.Read.All` for files) and goes through `read_resource`. Looking someone up by name or email address uses `People.Read` via `search_people`, and viewing one's own profile uses `User.Read` via `get_me`.